A Ruby app that drafts invoices for plumbers runs on a shared machine whose default Google login belongs to another project. The developer wants the code to state which Google identity the Claude calls use.

The SDK client for Claude Models on Google Cloud (Anthropic managed) accepts a Google credentials object at creation. It takes priority over Application Default Credentials, although a token provider (a function that returns access tokens) outranks it if one is also passed. In Ruby the option is `google_credentials`. The names across SDKs are:

- Python: `credentials`
- TypeScript: `googleAuth`
- C#: `GoogleCloudClientOptions.GoogleCredential`
- Java: `.googleCredentials()`
- PHP: `googleCredentials`
- Ruby: `google_credentials`
- Rust: `.auth(credentials)`

The Go SDK doesn't have this option. A Go client can take an `oauth2.TokenSource` as `TokenSource` or use Application Default Credentials.